# Worked Example: Switching Features in Claude Code

A developer has spent a long Claude Code session on a shopping cart. The cart is finished, and the next job is a user profile page.

**Step 1: look at the context.** She runs `/context` to see the state of the context window, the limited space for Claude's working memory, and identifies what is taking up the most of it.

**Step 2: pick a command.** Had she been continuing with the cart, `/compact` would have been the right move, since it summarizes the session and lets the work go on. The profile page is a new feature, though, and she does not want the cart discussion to bias it. She runs:

```
/clear
```

This wipes everything. Claude starts from scratch and holds no memory of the cart session.

**Step 3: confirm the effect.** Running `/context` a second time lets her compare the result with the first reading and see what changed.

**Step 4: begin with a detailed prompt.** Her first draft is "add a profile page." She replaces it with:

```
Add a profile page that shows the user's name and email, with an edit button. Follow the layout of the existing settings page.
```

The longer prompt uses a few more words now and less context overall. An unclear request would force Claude to explore more of the codebase and do its own reasoning about what she meant, which consumes far more space than the added sentences do.